A front-end developer listed his team's package host in a Claude Code settings file so that commands in the sandbox could reach it. On his company laptop, he can't tell whether that list counts.

Claude Code reports this in `/status` and in `claude doctor`. When managed settings set `allowManagedDomainsOnly`, both show a warning that names `sandbox.network.allowedDomains` and `allowManagedDomainsOnly`. The warning says `only allowed domains (and WebFetch domain rules) from managed settings are honored`.

Under this network lock, the `allowedDomains` entries in the file that the warning names don't apply, so his package host entry has no effect. He isn't required to do anything about the warning. If he needs the host and his organization's managed settings set the lock, his administrator has to add the domain to those settings. The warning remains until he also removes the entries from the named file.